An error result in the Claude API's browser use tool (`browser_toolset_20260801`), marked `is_error: true`, carries no `browser_state` block and must never carry `state_changes`, so it cannot report side effects. The two kinds of side effect are recovered differently. A download event that occurred during the failed call is sent in `state_changes` on the next successful result. A tab opened during the failed call gets no `tab_opened` entry at all. That tab is listed in the `tabs` inventory of the next successful result instead.